To keep requests small, the developer of a recipe-planning app wrote a helper that strips Claude's earlier reasoning out of the conversation between pantry lookups. Afterward, less of each request is served from the cache than before.

The cause lies in how interleaved thinking arranges a conversation. Interleaved thinking is reasoning that Claude does between tool calls, so more thinking blocks end up sitting between the tool results. Dropping or clearing one of those blocks invalidates more of the cache as a result.

The fix for the recipe app is to stop stripping the blocks inside the tool loop. When returning the next tool result in the Messages API, the app sends Claude's previous response back whole, with its thinking blocks included.